**Claude Code on Linux blocked my `pkill` because the pattern matches Claude itself. How do I still stop the process I'm after?**

Change the command so the Claude Code process falls outside the match. There are two ways. The first is a narrower pattern that matches only your target, such as the full path of the binary in place of a short substring. The second applies when the current shell started the processes: add `-P $$` alongside the pattern.

```bash
pkill -P $$ <pattern>
```

That form limits the match to the shell's own child processes. Claude Code refuses, on Linux only and since v2.1.214, when it tests a `pkill` or `pkill -f` pattern with `pgrep` and finds its own process ID in the result.